**Q: What would a support team or a finance team actually do with Claude on Google Cloud?**

A: Anthropic describes both use cases on its Claude on Google Cloud page. For customer support, it lists ticket triage, complex inquiries, and multi-step support workflows, handled "with the context and conversational tone customers expect." For financial analysis, it describes two progressions: taking teams from entry-level analysis to advanced predictive modeling, and moving beyond manual processes to intelligent risk management. Customer support and financial analysis are two of the four use cases Anthropic names for running Claude on Google Cloud; the other two are AI agents and coding.